**When the MCP tunnel's cert-renew CronJob fires, I figure it calls Anthropic for a new certificate and then bounces my pods. Should I plan for that restart?**

Neither of those happens. In the Anthropic Helm chart for Claude Platform MCP tunnels (research preview), the cert-renew job that comes with programmatic access renews locally. It issues the new server certificate using the CA already held in the Secret and sends no API requests. The only permissions it depends on are the Kubernetes RBAC that the chart grants.

Once the certificate changes, the proxy hot-reloads it from the mounted Secret, so the Deployment doesn't need restarting.